**Q: I joined a channel someone else set up, and I honestly have no idea whether Claude Tag is hooked up to our Notion there. How do I find out, and what do I do if it isn't?**

Ask Claude in that Slack channel. Post this message:

```text
@Claude what can you access from this channel?
```

That is how you check which connections the channel has for Claude Tag. A connection is the link that lets Claude read from a tool such as Google Drive, Notion, or Confluence. If the one you need is missing, an admin can add it. Run this check before asking for a document review, because reviews require a "Knowledge and docs" connection for reading both the documents and the checklist or policy.